**Our PHP job should log "Claude rejected it" separately from "we never reached Claude". Which two exceptions split that way?**

Use `APIStatusException` and `APIConnectionException`, both in `Anthropic\Core\Exceptions`. The first catches every error response from the Claude API, plus an error event sent inside a stream. Its `status` lets you pick out a status with no class of its own, such as 402. The second catches a connection failure before a response arrives, or a client timeout.

```php
try {
    // Claude API call
} catch (APIStatusException $e) {
    if ($e->status === 402) { /* billing problem */ }
} catch (APIConnectionException $e) {
    // no response arrived, or the client timed out
}
```

`APIException` catches both kinds in one block. One gap remains for streaming: `APIException` does not catch a connection that drops in mid-stream.